Every new brand that a white-label shopping assistant signs gets its own Claude Platform workspace. Each time, someone follows a checklist of clicks to connect the company's Google Cloud KMS key, and the lead developer has started recording browser macros to replay them.

Macros are unnecessary. The feature is customer-managed encryption keys (CMEK), and on Claude Platform the work of adding a Google Cloud KMS key and attaching it to a workspace can be scripted with the Admin API instead of being done in the Claude Console.

The Google Cloud preparation still comes first: the key needs the label `anthropic-org-<ORGANIZATION_UUID>` set to `true`, with the organization ID in lowercase, and Anthropic's service account needs access to it. The script deserves careful testing, because an attached key can't be removed or replaced, and Anthropic can't recover the protected data if the key is deleted.